Security analysts lose mental effort when they jump from one tool to another, and they can overlook patterns in the signals they review. Anthropic's case study of one cybersecurity customer describes an AI agent that addresses both problems, spotting patterns people might not catch and removing the burden of switching context, so that teams have room for strategic threat hunting and incident response. It is the agent built by Panther, running on Claude in Amazon Bedrock.